**Can I ship to Netlify directly from Claude Code?**

Yes, according to the Claude Marketplace listing for Netlify Enterprise. The listing says that teams can ship apps, sites and agents straight from Claude Code, and it names Claude artifacts as a second starting point. In both cases the destination is a global edge network. The listing also promises preview URLs on every change, meaning that each change has an address where it can be previewed. It groups these abilities under the heading "Deploy from Claude to production", which covers the path from something built with Claude to a running deployment on Netlify.